Can a user ask a follow-up question while an agent's long job on another system is unfinished, and get a reply? On the Claude Messages API the answer is yes, if the application marked the slow call with `status: "running"`. During that time Claude is also able to report on what is going on and to use other tools, whose calls need no special handling. The feature that allows this is called async tools.